The join-keys reference of the Claude for Manufacturing `data-consolidate` skill assigns two of its six join keys a source of truth outside the ERP. The lot / batch number links material, the parts made from it and the customers who received them, and its source of truth is the MES (manufacturing execution system) or quality export. The asset ID links a machine, its downtime and its maintenance history, and its source of truth is the CMMS (computerized maintenance management system) connector or the maintenance export.